Two friends compare notes after connecting their side projects to Claude on GitHub. Jonas, who has a Claude subscription, was asked how the workflows should authenticate. Wen never saw that question and wonders whether she missed a step.

Both ran `/install-github-app`, the Claude Code command for quick setup of the Claude Code GitHub Action. It asks the user to choose a credential: create a long-lived token with a Claude subscription, or paste in an API key. When Claude Code already has an API key, as Wen's did, the question is skipped and that key is used.

By default, Claude Code saves the credential as a repository secret whose name depends on the type. Wen's API key is stored as `ANTHROPIC_API_KEY`. Jonas chose the subscription token, so his secret is named `CLAUDE_CODE_OAUTH_TOKEN`.